All of a restaurant-management suite's Claude calls go through the cloud platform that also hosts its databases. Next quarter's plan has two items: let Anthropic distinguish each restaurant's traffic, and advertise a no-retention tier.

The first item calls for user profiles, which let Anthropic tell each end customer's traffic apart so that a restriction or ban can apply to one profile instead of the whole organization. Each restaurant is an end customer, because it uses Claude through the suite. Since the company uses Claude through a cloud platform, it starts with the separate guidance titled "Use user profiles on a cloud platform."

The second item is zero data retention (ZDR), and it starts with a question. A company on a cloud platform that plans to offer ZDR to its end customers first asks its account team whether it can.